Should two skills be merged? Is a sub-agent worth its latency? Which sources should the agent see? Anthropic's data team settles such questions about its Claude analytics skill with an hour-long run that changes a single component against an unchanged offline eval set and compares pass rates. Meaningful skill edits receive similar treatment, with before and after results on the relevant eval slice noted as a delta in the PR description, since a well-meant addition can lower accuracy. The team's June 3, 2026 article calls these ablation techniques.